A two-person agency has just taken on its first client who wants to advertise through ChatGPT Ads. Before adding anything to Claude, Tomás wants to know how much of the work one plugin could touch, since the client needs help with plans, ad text, spending and reports.

OpenAI Ads Optimizer by Automations.app, a Claude marketplace plugin, contains 19 skills. According to its listing, they cover campaign planning, context hints, creative, budgets, conversion measurement, reporting, feeds and policy review. That range includes the planning, creative, budget and reporting work on Tomás's list. Named skills include ad-copy-variant-studio for headline and description variants and budget-pacing-scenario for hypothetical spend. The skills are educational and independent, and the plugin is not affiliated with or endorsed by OpenAI.